Brilliant execution of a mediocre problem will have less impact than reasonably good execution of a well-chosen one, and extra time spent choosing the problem is the highest-leverage activity in science. That is the key message of the Intuition Pumps for Scientific Problem Ideation skill in Anthropic's bio-research plugin. To start the ideation process, Claude is instructed to wait until the user is ready and then walk them through Phase 1, the initial discovery questions.